Sixty days without an update on a reserved matter suggests that reserve recalibration is likely overdue, so the test `materiality == reserved` and `last_updated < today - 60d` raises a stale reserve flag. Thirty days is the threshold for ordinary staleness, checked as `last_updated < today - 30d` on matters that are not closed. A non-closed matter also counts as overdue once `next_deadline < today`. These date-based checks are anomaly rules of `/portfolio-status`, a skill in the litigation-legal plugin from Anthropic's claude-for-legal repository.